**Q: I keep hearing that AI has completely redefined what a startup founder does. Is that Anthropic's position too?**

Not quite. In "Same job, new rules," a chapter of Anthropic's guide *The Founder's Playbook: Building an AI-Native Startup*, the argument is that the founder's job hasn't changed in the AI era. A founder still has to find a real problem, build something that solves it, and scale it into a company that matters. What has changed, in the guide's view, is the path to get there. The playbook describes four stages of a startup (Idea, MVP, Launch and Scale) and says that across all four, AI compresses quarters into weeks.